**Which block types does the sample Python async tool loop print? Asking before I enable `thinking`.**

Only `text` blocks. The sample loop for async tools on the Claude Messages API, the feature that lets Claude keep working and talking while a slow tool runs, prints nothing else. If text from Claude comes back as a `thinking` block, the user doesn't see it.

The text isn't lost from the conversation, because the loop stores each response's whole `content` in `messages`, thinking blocks included. The limit is in what gets printed. The sample also leaves out the `thinking` parameter to stay short, so you add that yourself.